**Q: How big was Claude 2.1's context window in pages?**

Around 500 pages. In its December 6, 2023 article "Long context prompting for Claude 2.1," Anthropic described the recently launched Claude 2.1 as its state-of-the-art model and said it offered a 200K token context window, the equivalent of roughly 500 pages of information. The context window is the amount of text the model can take in at once. Anthropic called this window powerful but added a caution: it required some careful prompting to use effectively.